**Owner, Primary Owner and engineer: parallel starting points**

An Owner (the Owner or Primary Owner role) and the engineer who runs the tunnel stack open a Claude Enterprise MCP tunnel compromise response together. The Owner's entry point is Archive the tunnel, followed by the steps that name the Owner. The engineer's entry point is Save the logs, and the engineer runs the commands in each cluster and host. Beyond log saving, the engineer proceeds only for an archived tunnel. The check of each tunnel is the one exception to that limit.